A freelance contractor named Idris receives a tangled Zoom brief from a client and wants it turned into a structured plan. The Query Routing Playbook of the `zoom-general` skill, in the partner-built Zoom plugin in Anthropic's knowledge-work-plugins repository, has this goal. It converts a complex developer query into four outputs: `selected_skills`, `execution_order`, `assumptions` and `next_actions`. These are the fields of its JSON handoff contract, whose example is:

```json
{
  "selected_skills": [
    "zoom-general",
    "zoom-oauth",
    "zoom-meeting-sdk",
    "zoom-webhooks"
  ],
  "execution_order": [
    "zoom-general",
    "zoom-oauth",
    "zoom-meeting-sdk",
    "zoom-webhooks"
  ],
  "assumptions": [
    "embedded meeting experience required",
    "server-side event endpoint available"
  ],
  "next_actions": [
    "confirm OAuth scopes",
    "implement auth/token flow",
    "implement runtime integration",
    "implement event consumer and verification"
  ]
}
```

From such a handoff, Idris can read which skills apply, their order, what was assumed and what to do next.